# Two Compatibility Checks in the Zoom Video SDK for Web, Compared

The `ZoomVideo` module of the Zoom Video SDK for Web has two static methods with similar names. According to the API reference in the partner-built Zoom plugin for Claude, they answer different questions and return differently shaped objects.

| | `checkSystemRequirements()` | `checkFeatureRequirements()` |
|---|---|---|
| Purpose | Check browser compatibility | Check feature support |
| Return type | `MediaCompatibility` | `SupportFeatures` |
| Fields | `audio`, `video`, `screen` | `platform`, `supportFeatures`, `unSupportFeatures` |
| Field types | Three booleans | One string and two string arrays |

The system check gives three yes-or-no answers, and `screen` stands for screen share support. The feature check is more descriptive: `platform` holds browser or platform information, while the two arrays list supported and unsupported features. Note the capital S in `unSupportFeatures`.

```typescript
const { audio, video, screen } = ZoomVideo.checkSystemRequirements();
const { platform, supportFeatures, unSupportFeatures } =
  ZoomVideo.checkFeatureRequirements();
```

A third question, which media devices are available, has its own method. `getDevices(skip?)` enumerates them and returns `Promise<MediaDeviceInfo[]>`, so its result arrives asynchronously, whereas the two checks return their objects directly.

The same module supplies further tools that suit a preview screen. `createLocalVideoTrack(id?)` returns a `LocalVideoTrack` and `createLocalAudioTrack(id?)` returns a `LocalAudioTrack`, both intended for preview and both taking an optional ID. `preloadDependentAssets(path?)` preloads SDK assets, accepts an optional path and returns `void`.